**Which request headers are optional when downloading an Artifact version**

Of the two string headers listed for downloading one Artifact version through Anthropic's Compliance API, only one is marked optional, and that is `x-api-key`. The other, `anthropic-version`, carries no optional marking. The curl example for this operation reflects the difference: it sends `anthropic-version: 2026-10-21`, leaves out `x-api-key`, and passes the Compliance API key as a Bearer token in `Authorization`. The endpoint in question is Download Code Artifact Version Content.